**Running all 22 samples of the content moderation evaluation**

To test Anthropic's content policy enforcement pipeline on every one of its 22 labeled samples, change into the `capabilities/content_moderation/` directory of the claude-cookbooks repository and start a single script from there. Those samples span three kinds of content: ad creatives, product listings, and user comments and reviews. The script that covers the complete set is `run_eval.py`, kept in the cookbook's `evaluation` folder:

```bash
# from capabilities/content_moderation/, runs the full 22-sample evaluation:
python evaluation/run_eval.py
```